**Giving a shell-running shortcut only the access it needs**

A release engineer wants a Claude Code shortcut that pulls in repository state before Claude starts working, and she is unsure how much shell access to grant it. The command-development skill in the plugin-dev plugin (GitHub repository anthropics/claude-plugins-official) gives four best practices for bash commands inside slash commands, which are Markdown prompt files invoked as `/name`.

First, limit scope: write `Bash(git:*)` rather than `Bash(*)` in the `allowed-tools` frontmatter field. Second, use safe commands and avoid destructive operations. Third, handle errors by considering that a command may fail. Fourth, keep commands fast, because long-running commands slow invocation.

Since her shortcut needs only git, she narrows it to git and runs one quick command:

```markdown
---
description: Review code changes
allowed-tools: Read, Bash(git:*)
---

Files changed: !`git diff --name-only`
```